Deleting content from a tool result means Claude doesn't get it, which matters when a Claude Messages API async call returns `tool_reference` blocks in a progress update or in the late result that ends the call. To preserve blocks that Claude might need, give that one call a single final result with those blocks and nothing else. The rest of the conversation's calls may remain async, and the wait tool keeps its entry in `tools`. This fix is called turning the call into an ordinary call.